Model compatibility for the advisor tool, a beta feature of the Claude Messages API, is a check on two fields. The top-level `model` names the executor, which performs the task. The `model` inside the `advisor_20260301` tool definition names the advisor, which gives strategic guidance mid-generation. Those two values must form a supported pair. If they don't, the API rejects the request with a `400 invalid_request_error`, and the error names the pair it refused. Confirm the combination against the executor's list of supported advisors before sending anything.